# Several testers, one copy of the plugin

Five support engineers are reviewing a new Claude plugin. Their lead, Dmitri, has been emailing zips around, and testers now disagree about which version they have.

When a team tests a plugin together, a marketplace replaces the zip uploads. A marketplace is a Git repository that lists plugins in a `marketplace.json` file. Dmitri pushes the plugin folder to a repository set up that way and shares the repository URL.

Each tester then opens their plugins page in claude.ai (https://claude.ai/customize/plugins/yours), selects **Add > Add marketplace**, and enters the URL. Everyone installs the same copy, so bug reports refer to the same files. Uploading a zip through **Add > Upload plugin** remains the route for one person testing on their own account.